How long does an AI security server have to rule on a claude.ai upload? In Inference hooks file checks (beta for Claude Enterprise), the upload is held after Anthropic checks its size, reads its sensitivity labels and sends the file frame request. A returned `allow` releases the file, while `deny` refuses that upload, leaving the file unstored and the upload withheld from Claude. This sequence applies with **Check files** and **Enforce verdicts** on, outside shadow mode and inside the rollout percentage. The organization sets the server's time allowance in **File verdict timeout (ms)**.